**`available`, `unavailable` and `available_on_other_model`**

`available`, `unavailable` and `available_on_other_model` are the types of `stop_details.resumption` in a response under Resumable Messages, a Claude Platform beta. The first means that the turn can be resumed, and it comes with a token:

```json
{"type": "available", "token": "..."}
```

`available_on_other_model` appears at a refusal. Because further types can be added, code should test that the type equals `available`.